**Q: We usually keep KMS keys in a central security account. Is that where the EFS storage setup file expects the bucket's key?**

No, the key sits next to the bucket. The setup file for customer-owned storage on Amazon S3 in Enterprise Frontier Safeguards (EFS, in beta) creates a single-region KMS key in the same AWS account and the same region as the bucket, and it turns key rotation on.

On the bucket side, default encryption points to that key by its key ARN, and S3 Bucket Key is enabled. You can create these resources without the file, as long as what you build matches it, so keep the key's account, region, and these settings the same.